Nico Christie, co-founder of Fundamental Research Labs, stated the goal of the lab's spreadsheet tool this way: "Shortcut's mission is to give the feeling we get when using Claude to a billion spreadsheet users around the world." Christie put that number in context by saying that Excel is used by a billion or so people and spreadsheets by two billion.